# Questions about the locked configuration window in Claude Desktop on 3P

Claude Desktop on third-party (3P) is Claude Desktop with a managed configuration that activates third-party inference mode. Its in-app configuration window opens from **Developer → Configure Third-Party Inference…**.

**How should the window look on a managed device?**
It should be read-only, and confirming that is one step in verifying a deployment. If your profile intentionally sets nothing but app-behavior keys, the window stays editable, and that is expected.

**Our MDM says the profile reached a Mac, yet the window is editable. Why?**
No recognized key reached the app, whatever the MDM reports. On macOS the app reads managed keys by name, and a misspelled key is ignored silently instead of raising an error. Check the spelling of the keys in the profile.

**The window is locked on Windows. Does that prove the keys are correct?**
No. A misspelled value under `HKLM\SOFTWARE\Policies\Claude` still counts as machine policy and still locks the window. Compare each key's value in `managed-config.txt` with the value that you set.

**What does a typo look like on Linux (beta)?**
The app lists it in `managed-config.txt`, under `Parse errors`, as an unrecognized key.

**Where does `managed-config.txt` come from?**
It is part of the diagnostic report. Open **Help → Troubleshooting → Generate Diagnostic Report**, click **Export to file**, and look in the saved `.zip` file.

| Platform | Effect of a misspelled key | Where to look |
| - | - | - |
| macOS | Silently ignored | Key names in the profile; an editable window |
| Windows | Counts as policy and locks the window | Values in `managed-config.txt` |
| Linux (beta) | Reported as unrecognized | `Parse errors` in `managed-config.txt` |